**Music data from Spotify to radio in one Claude plugin**

For music figures that reach across Spotify, YouTube, TikTok, Instagram, Deezer, Shazam and radio, the Claude marketplace on claude.com lists a plugin whose description names all seven together. That coverage is the listing's own claim, attached to data on artists and tracks such as chart rankings and streaming numbers. The plugin that carries this description is Viberate music data.